**Q: Is there a CLI way to see the policy that's actually on my KMS key? I'm debugging a Claude encryption key and don't trust my local copy of the JSON.**

Yes. For a customer-managed encryption key (CMEK) in AWS KMS, this command prints the key policy:

```bash
aws kms get-key-policy \
  --region <REGION> \
  --key-id <KEY_ARN> \
  --policy-name default
```

Replace `<REGION>` with the key's region and `<KEY_ARN>` with the key's ARN, and leave the policy name as `default`.

On Claude Platform on AWS, put the output next to the policy on the CMEK setup page and look for differences, since a key policy mismatch makes attaching the key fail. The same output helps with a failed verification on AWS KMS, where the `org_uuid` and `compartment_uuid` conditions are things to inspect.